**Troubleshooting: applying for the Enterprise Frontier Safeguards platform program on Amazon Bedrock**

These entries cover problems for companies that serve Claude through Amazon Bedrock and are applying to offer Enterprise Frontier Safeguards (EFS) to their own customers.

**You can't get the application going.** Recheck the prerequisites. The AWS CLI must be 2.42.0 or later, and your AWS role must have `sts:GetWebIdentityToken` and `sts:TagGetWebIdentityToken`. You also need an AWS account for customer traffic, an Anthropic organization where the `ant` CLI is signed in as an Organization Admin, and permission to apply from your Anthropic and AWS account teams.

**You don't know where the portal token comes from.** It is the `applicationToken` value returned by this command:

```bash
aws bedrock start-trusted-access-program-account-application \
  --program-identifier anthropic-efs-platform \
  --region us-east-1
```

Insert it into `https://portal.anthropic.com/partner-login/aws#applicationToken=<application token>` and open the result within an hour. The link is a secret, so keep it private while troubleshooting.

**You are unsure which Anthropic organization to pick in the Verification Portal.** Sign in to the one that will hold your user profiles, which identify your customers to Anthropic. From there you link the AWS account, apply as a platform, and accept the EFS terms for customer use. Settle the choice beforehand, since you have no way to unlink the account on your own afterward.

**Your company has a Business Associate Agreement (BAA).** A BAA with Anthropic means EFS is not currently available to your organization on Amazon Bedrock. A BAA with your cloud provider does not permit protected health information (PHI) in EFS traffic; traffic that includes PHI must stay off EFS.